**`remoteFileDownloads` in a profile with other keys**

`remoteFileDownloads` must be set twice when the Claude Desktop profile that holds it contains any key other than app-behavior keys, such as an inference provider or bootstrap key. Set the same value in the bootstrap response or the Enterprise Admin Console too. A bootstrap server or console that leaves `remoteFileDownloads` out overrides the profile's value, and the key then counts as unset. The key limits downloads from SSH hosts and WSL Code sessions and requires Claude Desktop 5.1231.0 or later.